**Timeline of an engineering session with one lead and two specialists**

Consider a Claude Managed Agents (beta) multiagent session asked to add retry logic to a job queue. The coordinator, called the lead, runs on `claude-opus-5-6`. Two specialists were created beforehand with the Python SDK's `client.beta.agents.create`: `reviewer`, a read-only concurrency reviewer, and `test_writer`, both on `claude-sonnet-5-6`. The `subagents` part of the lead's `multiagent_20261001` block puts their ID strings and the `self` object in one list:

```python
"subagents": {"type": "enabled",
              "predefined_agents": [reviewer.id, test_writer.id, {"type": "self"}]}
```

The lead's `system` prompt lays out the following order of work.

**First, the change.** The lead edits the code itself.

**Next, the reviews.** The lead writes one brief, naming the changed file paths and the invariants that must hold, and sends that identical brief to several reviewer threads. The roster names the reviewer once, which is sufficient because a rostered agent can be spawned many times. Each thread is context-isolated, so the passes are independent. All threads share the container's filesystem, where the changed files are.

**Alongside the reviews, the tests.** The test writer receives a self-contained brief with the module path, the behavior to pin down and the test command. Its prompt has it add test files, run them and report the results, leaving non-test code alone.

**Then, the merge of findings.** Several reviewers looking at one change may report the same problem, so the lead de-duplicates the findings. It checks each remaining finding against the code.

**Last, the fix and the summary.** Both stay with the lead.

The `{"type": "self"}` entry is there for cases in which a copy of the lead can own one independent change. Such a copy cannot delegate further.